Two nearly identical errors appear in the logs of a ticketing company's developer-productivity report, differing only in a few words. The developer reduced the request rate, and neither went away.

Both are the retention overrides 503 (`overloaded_error`) from the Claude Compliance API's local session endpoints, which cover sessions run on users' machines. The list endpoint words it like this:

```text
The local-sessions index cannot currently evaluate retention overrides for this page. Try again later.
```

The retrieve and messages endpoints replace `for this page` with `for this session`.

In either form, a retention or data-handling setting that applies to one or more of the requested sessions could not be evaluated yet. Slowing down had no effect because load is not the cause. The condition depends on the data and settings of the organization that ran the session, and it can persist for an extended period. Matching on `retention overrides` catches both wordings.